**If someone adds a session to a project later, does its earlier usage show up under that project?**

That depends on the date of the usage. In the Claude Platform Usage and Cost Analytics API, whose reports by project are in beta (header `analytics-usage-cost-2026-08-24`), usage that had no project when it occurred stays in the rows with no project, unless it's from before December 15, 2026 (UTC).

Unassigned usage from before that date can be listed under the project that its session had when the data was last calculated. This happens only if that project's ID starts with `claude_proj_`. With any other ID, such as an upgraded project's `chan_` ID, the usage is in the rows with no project.